Non-session work items can come out of the work queue on a Claude Managed Agents self-hosted environment, and they should not get a container. Who filters them depends on how items are handled. When the polling loop passes each claimed item to the SDK worker's `handle_item()` (`handleItem()` in TypeScript, `HandleItem()` in Go), the filtering is automatic. An orchestrator that launches containers on its own has to add the check and skip items where `work.data.type != "session"`.